Global FinTech companies, HealthTechs and crypto marketplaces are the customer types that Lorikeet cites in its Claude marketplace listing, together with "other complex businesses." Lorikeet describes itself as a platform through which complex and regulated businesses provide a universal concierge to their own customers, and this list of sectors is its account of who uses it.